Ivan supports an admin console. The one guide on user permissions was written for developers and has grown to cover several other subjects. Nontechnical admins keep opening tickets, and he wonders whether another edit will do.

In the customer-support plugin from Anthropic's knowledge-work-plugins repository, the `/kb-article` skill names four conditions for creating a new knowledge base article. A new feature or product area needs documentation. A resolved ticket reveals a gap, meaning no article exists for the topic. An existing article covers too many topics and should be split. A different audience needs the same information explained differently. Ivan's guide meets the last two, so the skill's criteria point to splitting the overgrown page and writing a new article that explains permissions for admins.